**Self-check: true or false**

Each statement is about a Claude Managed Agents session (beta) with async tools enabled, meaning that the agent goes on working while its tool calls run.

**1. Sending the same `user.custom_tool_result` twice corrupts the call.**
False. A second result has no effect on the call. The risk runs the other way: the call waits until it has a result, so a send that fails with a network error, a 429 or a 5xx status should be repeated.

**2. A second `session.status_idle` event with `requires_action` for the same call means that the tool must run again.**
False. The session can go idle repeatedly for one open call when nothing else runs while your tool works. If the call is already started, every such event can be ignored.

**3. Once the server closes a call, your tool code may still be executing.**
True. After a close, such as at an interrupt, your code keeps going and a self-hosted worker can still run the call. The server disregards your result and writes an error result, which the client should watch for.

**4. Only the session's own agent needs a model that supports async tools.**
False. Every predefined agent listed for subagents or workflows needs one too. The setting extends to the primary thread, subagents and workflow run threads.

**5. A C# client enables the feature through a field named `asyncTools`.**
False. C# and Go use `AsyncTools` for `async_tools`, while `asyncTools` is the Java and PHP spelling. For `evaluated_permission` on tool call events, the split is the same: `EvaluatedPermission` in C# and Go, `evaluatedPermission` in Java and PHP.